**Q: Hi all! I'm building my first agent with Claude Managed Agents and want it to read only a handful of trusted sites. What do I configure, and are there any gotchas?**

Configure the agent toolset. Its `web_search` and `web_fetch` entries each take either `allowed_domains` (the tool can reach only these hosts) or `blocked_domains` (the tool can never reach these hosts). For trusted sites, use `allowed_domains`, and set it on both entries, because each tool carries its own list.

Three limits apply in Managed Agents that the Messages API doesn't have:

* A list holds at most 64 domains.
* Every domain must be ASCII.
* Domains for `web_fetch` cannot include a path.

The feature is in Beta in Managed Agents, so send the `managed-agents-2026-04-01` beta header.